**Claude Code always used to keep my IDE extension up to date just from launching `claude` in the Cursor terminal. That still happens, right?**

Only on older versions. Before v2.1.318, starting `claude` in a VS Code, Cursor, or Devin Desktop terminal made Claude Code install or update its IDE extension, unless the `autoInstallIdeExtension` key in `~/.claude.json` was `false`. From v2.1.318 on, starting `claude` neither installs nor updates the extension.

On those newer versions, `autoInstallIdeExtension` governs the `/ide` command. With the default value of `true`, running `/ide` from an external terminal installs the extension in a running VS Code, Cursor, or Devin Desktop.